A logistics company is building a route-planning assistant whose progress dispatchers can watch live. The infrastructure lead has to know two things before approving the project: where the capability is offered, and whether it is still in beta.

The capability is the session event stream of Claude Managed Agents, through which an application follows an agent session and sends events to steer it. It has beta status, and its beta header is `managed-agents-2026-04-01`. Four platforms offer it, each in beta: the Claude API, Amazon Bedrock, Claude Platform on AWS, and Claude Models on Google Cloud (Anthropic managed). The lead can record the feature as beta whichever of the four the company picks. In the Python SDK the calls sit under the beta namespace, as in `client.beta.sessions.events.stream(session.id)`.